**Briefing: Anthropic's Prompt Engineering Interactive Tutorial - Bedrock Edition**

*What it is.* Anthropic's Prompt Engineering Interactive Tutorial - Bedrock Edition is a course in the anthropics/courses GitHub repository, stored in the folder `prompt_engineering_interactive_tutorial/AmazonBedrock`. Its README says the course is intended to provide "a comprehensive step-by-step understanding of how to engineer optimal prompts within Claude, using Bedrock."

*What learners should be able to do afterward.* The README lists four goals:

1. Master the basic structure of a good prompt.
2. Recognize common failure modes and learn the '80/20' techniques to address them.
3. Understand Claude's strengths and weaknesses.
4. Build strong prompts from scratch for common use cases.

*How it is organized.* There are 9 chapters, and each pairs a lesson with a set of exercises. An appendix of more advanced methods follows them. The course is meant to be taken in chapter order, and the starting point is `01_Basic Prompt Structure`.

*Which model it uses.* The Bedrock Edition works with Claude 3 Haiku. When the README was written, it described Claude 3 Haiku as Anthropic's smallest, fastest and cheapest model. It also said that Anthropic had two other models, Claude 3 Sonnet and Claude 3 Opus, which were more intelligent than Haiku, and it named Opus as the most intelligent.